`verdicts` is an optional list in a Safety Case response file, the JSON answer that your team writes in Enterprise Frontier Safeguards (beta). It judges messages separately and is never `null`. Each entry has an `item_id`, a `determination`, and, with `violation`, an optional `policy_category`. The list doesn't have to cover every message, but each `item_id` must be in the Safety Case and can appear only once.

```json
"verdicts": [
  {
    "item_id": "msg_01XFDUDYJgAACzvnptvVoYEL",
    "determination": "violation",
    "policy_category": "cyber"
  }
]
```